**What `npx`, `uvx`, and digest pins cover**

`npx` and `uvx` are launchers used to run local Model Context Protocol (MCP) servers from packages. Pinning a version with such a launcher fixes only the top-level package. Its transitive dependencies, the packages it pulls in, are typically resolved fresh at install time, and that is exactly where a compromised dependency arrives. A container image pinned by digest has wider coverage, freezing the entire dependency tree. A digest reference takes this form:

```
image@sha256:...
```